Luca, a data engineer on a company MacBook, finds that whenever Claude runs `pip` or `curl` during a task, the command can't connect. His IT team runs a small relay on each laptop that logs in to the corporate proxy, and they entered the relay's address with `https://`.

That prefix is the cause. In Claude Desktop on 3P (1.44121.1 or later), the managed key `egressProxyUrl` can point at a local forwarding proxy on the device, but an `https://` loopback proxy cannot pass TLS verification from inside the sandboxed shell, the isolated environment where task commands run. The shell's commands fail to connect, and the app logs a warning at sandbox start when it sees this combination.

IT should write the address as `http://127.0.0.1:<port>`, with the relay's port number, then have Luca quit and reopen Claude Desktop.